**Q: I set `CLAUDE_CODE_MCP_STARTUP_WAIT_MS` to `0`, but my non-interactive Claude Code run can still pause briefly on the first turn. Am I right that tools named in `--allowedTools` cause this?**

You're right that they can. Claude Code 2.1.284 changed the non-interactive first turn to still wait up to 2s for MCP servers that are connecting, even when `CLAUDE_CODE_MCP_STARTUP_WAIT_MS` is `0`. The wait applies to connecting servers named by `--allowedTools` or by an `mcp_tool` hook, so a hook of that kind can also account for the pause. The 2s figure is an upper limit, and the change as described covers the first turn of a non-interactive run.